Update Bundle Repositories, the beta Claude API endpoint that replaces the GitHub repositories a Claude Tag Bundle grants Claude access to, leaves as it is any access that a read does not return. A read omits access to a personal account's repositories and access that Claude's GitHub App cannot use now. One exception applies: adding `owner/*` removes access to a repository that Claude's GitHub App no longer reaches in that GitHub organization.